One integration test for a fishing-tournament leaderboard generator fails now and then. It waits for the agent's session to go idle, lists the session's files once, and asserts that the standings file is present. Rerunning the test usually passes.

The timing is expected in Claude Managed Agents (beta). Files that the agent writes to `/mnt/session/outputs/` show up in the session-scoped Files API list shortly after the writing ends, sometimes a few seconds after the session has gone idle. A single immediate check can come too early.

The test should pause briefly and repeat this Python call when the file is absent:

```python
files = client.beta.files.list(
    scope_id="sesn_abc123",
    betas=["managed-agents-2026-04-01"],
)
```

No extra readiness check is needed afterward. A file that appears in the list has finished uploading, so the test can go straight on to download it.